A game studio is hiring an outside team to build artwork, and its counsel, Aisha, has three worries: how much either side can be sued for, who pays if a third party claims the art was copied, and who owns the finished work.

These map to three clause categories in the review-contract skill from Anthropic's Legal Productivity Plugin (anthropics/knowledge-work-plugins). For limitation of liability, the key review points are the cap amount, carveouts (liabilities left outside the cap), whether it is mutual or unilateral, and consequential damages. For indemnification, the points are scope, mutual vs. unilateral, cap, IP infringement and data breach. For IP ownership, they are pre-existing IP, developed IP, work-for-hire, license grants and assignment. The skill has Claude assess each of these against the studio's playbook or generic standards, with a qualified legal professional reviewing the result.